**Controlling how often the Claude Code quality survey appears**

*I'm an enterprise admin for our Claude Code rollout. Developers mention a survey about session quality. Where did it come from, and do I have any say in how frequently it's sampled?*

You do. The session quality survey was added in Claude Code 2.1.76, released on March 14, 2026. That release also gave enterprise admins a way to configure its sample rate, through a setting named `feedbackSurveyRate`. Adjust that setting to choose the rate at which the survey is sampled. Because the survey and the setting arrived together in 2.1.76, developers can run `claude --version` to check whether their installation is recent enough to include them.